**Q: Two edge cases for my MCP client cache: a tool call fails although my cached tool list hasn't expired, and a refresh fails because the server is down. How strict are the expiry rules?**

They allow flexibility in both directions. Under the Model Context Protocol (MCP) specification, version 2026-07-28, a client MAY re-fetch before the time-to-live (`ttlMs`) expires if it has reason to believe the data changed. An unexpected error on a tool call indicating that the method was not found or the parameters were invalid is such a reason, so requesting `tools/list` early is fine.

For the second case, a client MAY serve a stale response when errors occur during re-fetching, for example network issues or server downtime. Both behaviors are permitted options, and neither is required.